SEP-932, the Specification Enhancement Proposal (SEP) created on 2025-07-08 that set out governance for the Model Context Protocol (MCP), looked to existing open source projects for its design. Its rationale named Python, PyTorch and Rust as examples of successful projects that inspired the model. The key design decisions it went on to list were a hierarchical structure, membership held by individuals rather than companies, and the SEP process for protocol changes.